**What is the Swift LSP plugin for Claude Code?**

Swift LSP is a plugin listed in the Claude plugin marketplace that connects Apple's SourceKit-LSP to Claude Code. SourceKit-LSP is a language server for Swift, and the plugin integrates it so that Claude Code has code intelligence when working on Swift projects. According to the marketplace listing, that code intelligence includes code completion, jump-to-definition, find references and real-time diagnostics for `.swift` files. The language server itself is Apple's, and the plugin's job is the integration with Claude Code.